Turning off sharing is the step to take when a Claude chat shared by public link (Free, Pro, Max, and Ultra plans) shows up in search results. It is done from the Share menu by setting the chat to Private, or from Settings > Privacy > Shared chats. The link stops working immediately, so nobody can click through and read the chat. Search engines drop dead and noindexed pages (those marked not to be shown in results) on their own recrawl schedule, which can take some time.